**The cache key as a hash of the Claude prompt prefix**

The cache key for a Claude prompt caching entry is a cryptographic hash of the prompt up to the cache control point, the place marked with `cache_control`. Only a request with an identical prompt can access that entry. Matching text is not the sole condition, because entries are separated by organization and never shared across organizations, even when the prompts are identical. Some platforms add isolation by workspace within an organization.